**A spending explorer fails on page three**

A university IT group built an internal screen for browsing Claude Enterprise spending. Staff can page through results and switch the sort order at any time. Whenever someone re-sorts halfway through, the next request fails with a 400 error.

The screen reads the cost and usage endpoints of the Claude Enterprise Analytics API, and it keeps sending the pagination cursor, the marker for where the next page begins. On those endpoints a cursor is bound to the query that issued it. Changing `products[]`, `group_by[]`, `order_by`, the date range, or any filter while passing an old cursor returns a 400 error.

The fix has two parts. Hold every query parameter constant while walking through one sequence of pages. When a user changes anything, discard the stored cursor and request the first page of the new query with no cursor.